Retention and conflicts purposes are the reasons that finished matters stay readable in Anthropic's privacy-legal plugin from the claude-for-legal repository. Ending a matter therefore archives it and removes nothing. Its folder is relocated from `matters/<slug>/` to `matters/_archived/<slug>/`, and a "Closed" entry with the date is added to `history.md`, the matter's dated log. The command that performs this is the `close <slug>` subcommand of the matter-workspace skill, whose description includes the instruction "never delete".